**What happens to my `cache_control` markers when the Claude SDK message thread helper resends old turns?**

Those on earlier turns are removed, and the rest are untouched. Message threads (beta on the Claude API) normally send only new messages, but the SDK helper sometimes has to transmit earlier turns again. Two examples are a replay, where the full conversation goes out in a new create request, and the first turn of a fork, a copy of the thread made with `thread.fork()` in Python. In those requests the helper omits the `cache_control` breakpoints that the earlier turns carried.

Four things are sent exactly as you supplied them: your newest messages, `system`, `tools`, and the top-level `cache_control`. A breakpoint placed on your latest message therefore still reaches the API.